An analyst may need to construct a discounted cash flow (DCF) model, compare a company with similar ones through comparable company analysis, or set up the structure of a leveraged buyout (LBO). The same person may also have a financial model or a pitch deck that needs reviewing. All of these tasks appear as stated uses of a single plugin in the Claude marketplace, and that plugin is called Financial Analysis.